**Evals in a preserved-thinking migration**

An eval is required for three kinds of preserved-thinking fix: replacing a compaction scheme, choosing to drop thinking at a boundary, and changing what Claude is told or trusts (moving a file out of `system`, sending fewer reminders). The other fixes, which keep `thinking` blocks valid on models like Claude Fable 5.2, preserve behavior because they change how history is carried, not what the model is told. A safety fix never waits for the eval. With no eval, the drop count remains a measurement, and any fix that removes an edit is safe to propose.